A script that searches for an environment by scanning the results of one list request may miss it, because Claude Managed Agents (beta) paginates its list of environments, the reusable templates behind session containers. To cover the whole set, the script moves through the pages in turn. Two parameters control this on `GET /v1/environments`: `limit` and `page`.